Distributing approved plugins across an organization, sharing plugins with the community, and building on existing solutions to common development challenges are three goals that one Claude Code feature serves. Plugins here are installable packages of Claude Code customizations, and building and hosting them is open to anyone, as is assembling a curated collection that other developers can discover and install from. Anthropic calls such a collection a plugin marketplace.